**Does the Cookbook vulnerability agent's threat model only cover overflows and use-after-free, or other stuff too?**

Other issues appeared as well. In the sample run of the Claude Cookbook vulnerability detection agent (April 22, 2026, Claude Agent SDK with `claude-opus-4-7`), the first draft threat model for the test file `canary.c` listed four threats beyond memory corruption:

- Unchecked `malloc` returns in `parse_alpha` and `parse_charlie`, which can cause a NULL-dereference denial of service.
- A heap pointer leak through `printf("%p", p)`, which aids exploitation of the heap overflow and the use-after-free.
- Unvalidated handling of the `argv[1]` path, so the process opens any readable path, including symlinks and device nodes such as `/dev/zero`.
- Silent truncation of input at 4096 bytes, which the draft classed as a logic bug and rated low.